Nobody at a two-person subtitle translation shop wants to maintain a table of which backup model should handle which kind of declined dialogue.

On the Claude API, server-side fallback (beta, header `server-side-fallback-2026-07-01`) can make that choice. The request sets:

```json
{ "fallbacks": "default" }
```

When a safety classifier refuses, the category of the refusal determines which model runs next. Anthropic defines this routing for each model and may change it, so the shop shouldn't hard-code an expected backup.

Two limits matter. Default routing goes one level deep: a refusal from the selected model becomes the response. And `"default"` has no entry to hold settings, so if the shop wants its own `max_tokens` or `thinking` on the backup, it names models in a `fallbacks` list instead.